The `-fast` suffix marks fast mode model IDs on Microsoft Foundry. Fast mode, Claude's faster inference configuration, has separate model IDs on that platform, such as `claude-fable-5-2-fast` for Claude Fable 5.2. To use it, send Messages API requests to a deployment of the fast mode model, and omit the `speed` parameter, because the deployment determines the speed.